An automation developer, Ilse, finds two long identifiers in a log line written after her job added a network rule for Claude's sessions. She cannot remember which belongs to the rule and which to the thing that holds it.

The prefixes settle it. Her job calls Create Bundle Domain, a beta Claude Tag endpoint of the Claude API. A Bundle Domain is a rule that allows or blocks requests in the sessions that can use a Bundle. In the response, `id` identifies the new Bundle Domain and starts with `apr_`, while `bundle_id` identifies the Bundle and starts with `capp_`:

```json
{
  "id": "apr_01SvpyRQK3nN6eH9uhRA7n1q",
  "bundle_id": "capp_011CZkZjLP1cWxj5EtMmdgbq"
}
```

This excerpt shows only those two fields. The `capp_` value is the one that goes into the path `/v1/organizations/claude_tag/bundles/{bundle_id}/domains` when Ilse adds another rule.